An event catering company keeps cloning its menu-planning agent. Whenever a client needs special instructions or a different set of tools, a script copies the agent, edits the copy, runs one session and leaves the clone behind. There are now dozens.

Claude Managed Agents removed the need for clones on June 30, 2026, when session creation began accepting overrides of the agent's configuration. On `POST /v1/sessions`, the developer passes `agent` with the type below. The fragment shows only the type, and the replacement settings accompany it.

```json
{"agent": {"type": "agent_with_overrides"}}
```

An override could replace the model, system prompt, tools, MCP servers or skills. It applied to that single session, and the agent itself was unchanged. A vegan gala can get its own system prompt while the next client's session runs with the menu-planning agent's usual configuration.